**Counting untagged sessions gives a suspiciously high number**

*My report treats every Compliance API remote session with an empty `tags` object as "user forgot the cost code". Nearly everything is flagged. Is my logic wrong?*

Probably. An empty object is what a session with no tags returns, but `{}` has other causes too. On the remote session endpoints for Claude Enterprise, which cover sessions in the cloud, `tags` can also be `{}` when:

* the session belongs to a project,
* the session is stored under a customer-managed encryption key, or
* the session's organization isn't eligible for tags.

Those are examples of such cases, not a complete list. A value of `{}` alone therefore doesn't show that the owner neglected to tag the session.